**Q: How do I turn on forked subagents in Claude Code? I'm on an external build.**

Set the environment variable `CLAUDE_CODE_FORK_SUBAGENT` to `1`. Claude Code, Anthropic's agentic coding tool for the terminal, made forked subagents available to enable on external builds in version 2.1.117, and this variable is the switch that its changelog names:

```bash
CLAUDE_CODE_FORK_SUBAGENT=1 claude
```

The release note reads: "Forked subagents can now be enabled on external builds by setting `CLAUDE_CODE_FORK_SUBAGENT=1`". In that release the feature was something you enabled yourself through the environment, so check that your build is 2.1.117 or later before setting the variable.